Keeping an application's data in one DynamoDB table is done with composite keys in the sample project management app specified for Anthropic's archived re:Invent 2025 coding agent demo. The partition key takes one of four forms: `PROJ#{projectId}`, `ISSUE#{issueId}`, `SPRINT#{sprintId}` or `USER#{userId}`. The sort key also has four: `METADATA`, `ISSUE#{issueId}`, `COMMENT#{commentId}` or `ACTIVITY#{timestamp}`. This single-table key scheme is the one written into `prompts/canopy/BUILD_PLAN.md` for Canopy.